**Idea: split memory events in the Compliance API feed into "user did it" and "Anthropic did it" by testing for an all-zero IP. Workable?**

That test can't separate the two. On the Activity Feed's memory activities, which are `platform_memory_store_created`, `platform_memory_created`, `platform_memory_updated`, and `platform_memory_deleted`, an `ip_address` of `0.0.0.0` means that no client address was recorded. The value does not show whether the user or Anthropic acted. Treat it as an unknown address. The `user_actor` label on an activity doesn't settle the question either, because processes that Anthropic runs on a user's behalf can appear under that type.